Claude Enterprise lets teams at an investment firm ask questions across the firm's research, data, and documents, and the answers come with citations. Anthropic's guide "The AI investment firm" gives two examples of how analysts use it: they ask Claude to get them up to speed on a name, or they ask it to draft a first take.